**Q: Which tools handle accounts in Badger Maps (Standard) for Claude? Exact names, please.**

The Claude marketplace listing for Badger Maps (Standard), from the Badger Maps field sales platform, names ten account tools. Two create or remove an account: `create_account` and `delete_account`. Four have names beginning with "get": `get_account`, `get_account_brief`, `get_account_by_external_id` and `get_accounts_in_area`. Listing and searching are covered by `list_accounts` and `search_accounts`. The last two make changes, namely `update_account` and `update_account_address`. Watch the plural in `get_accounts_in_area`, since the other three "get" tools use the singular "account." These ten are part of the 21 tools named in the listing.